**Q: If an Agent SDK result has subtype `success`, I can just print `result` as the answer, right?**

Check `is_error` first. In the Claude Agent SDK, a loop that ends on a failed API request, such as a rate limit, still reports subtype `success`, but `is_error` is true and `result` holds error text, which can be empty. Branch like this in Python, where `message` is the final `ResultMessage`:

```python
if message.subtype == "success" and message.is_error:
    print(f"Error: {message.result}")
elif message.subtype == "success":
    print(f"Done: {message.result}")
elif message.subtype == "error_max_turns":
    print("Hit turn limit.")
elif message.subtype == "error_max_budget_usd":
    print("Hit budget limit.")
else:
    print(f"Stopped: {message.subtype}")
```

The last branch catches any other subtype. Only `success` carries the `result` field, so don't read it in the other branches. TypeScript uses the same subtype names.